Grouping Security posture attestation events by security control calls for an identifier, and values like `directory_sync_enabled` or `oauth_conditional_access` serve that purpose. Handle such a value as an opaque string. In Anthropic's Compliance API it arrives in the `control` field of an `org_security_control_attestation_updated` activity in the Activity Feed. Beyond the standard Activity object's fields, this activity type defines four more string fields alongside it: `action`, `status`, `previous_status`, and `review_date`.

```json
"control": "directory_sync_enabled"
```